An ordinary PHP loop is all it takes to consume events from a Claude Managed Agents session. Iterate over the value returned by the beta SDK's `streamStream()` method, tell events apart by comparing a string property against names like `agent.message` or `session.error`, and clean up when you have broken out. The three pieces of syntax are `foreach ($stream as $event)`, `$event->type` and `$stream->close()`, with the close call placed on the line after the loop.